**Q: I'm a marketer. I heard the marketing-claims-review skill in claude-for-legal suggests rewrites but isn't meant to author my campaign or take over the voice. True?**

That's accurate. The skill, from Anthropic's product-legal plugin, says of itself: "It doesn't write the marketing. It fixes what's wrong with it." You bring the copy, and it proposes alternative phrasing where a claim creates exposure. Those suggested rewrites are meant to keep the energy of the original, but the marketer owns the voice. One of the skill's own examples shows the scale of the change: "Finally, a secure alternative," which implies that competitors are insecure, becomes "Finally, security you can verify."